Net Change in Cash, as the 3-statement-model skill's formula reference in anthropics/financial-services defines it, is the sum of cash from operations (CFO), cash from investing (CFI) and cash from financing (CFF). Adding that figure to Beginning Cash produces Ending Cash, which is then linked to the Cash line of the balance sheet (BS).

```
Net Change in Cash = CFO + CFI + CFF
Beginning Cash
+ Net Change in Cash
= Ending Cash (LINK TO: BS Cash)
```